**Q: Our sync script reapplies Managed Agents environment config on every deploy and re-archives old environments. Will that flood my webhook endpoint?**

Repeats that change nothing stay quiet. Claude Managed Agents has four environment webhooks, and two of them skip redundant calls:

- `environment.created` fires when an environment is created.
- `environment.updated` fires only when at least one field changed. A no-op update emits nothing.
- `environment.archived` fires on archival. Re-archiving an already-archived environment emits nothing.
- `environment.deleted` fires on deletion, including when the environment was already archived.

Your script will therefore generate events only for real changes. For the same reason, don't have it wait for a webhook to confirm a no-op update or a repeat archive. After `environment.deleted`, no object remains to fetch, so treat the event as final.